Every linked cloud account, meaning an AWS account, Google Cloud project, or Azure subscription that you've proved to Anthropic you administer, can receive programs that your organization is already approved for. Those programs can apply to Claude usage in the account once the link exists. You also can't reverse the link yourself, since only Anthropic can unlink the account or move it to another organization. For both reasons, link only the accounts that should have your programs.